**Q: If I set Publishing to "Requires review" in our Claude organization and approve someone's skill once, their later updates just go live, right?**

No. With **Publishing** set to "Requires review" in the "Policy" tab of Organization settings > Plugins & skills (Claude Team and Enterprise plans), each later version goes through the same review as the first one. Users can submit skills and plugins to the organization library, but an owner has to approve every submission before it's published.

When submitting, the user also proposes how the item is offered. That proposal isn't binding: at approval time, the owner can accept it or change it.